**Q: How should I lay out a system prompt example that teaches Claude Fable 5.1 to quote search results properly? My retrieval tool isn't named web_search.**

Nest three tags inside `<example>`. In this skeleton, fill in each `...`:

```text
<example>
<user>...</user>
<response>
[web_search: ...]
...
</response>
<rationale>CORRECT: ...</rationale>
</example>
```

`<user>` holds the request. `<response>` shows reworded indirect speech with just one short phrase marked as a quotation, for instance an editorial calling a bridge closure "entirely foreseeable." `<rationale>` explains why the response is right.

The `[web_search: ...]` lines are placeholders, so change them to your own tool's name. Claude Fable 5.1 then reads them as templated tool output and not as literal text it should emit.